**`web_search` and `web_fetch`: location and layered limits**

`web_search` and `web_fetch` are Claude Managed Agents (beta) tools that execute outside the sandbox, on Anthropic's servers. Each one is limited by its own domain list. Your organization's web search and web fetch settings in the Claude Console limit them as well. When the cloud environment is `limited`, the environment's allowed hosts become a further limit on both tools.